Invite links, email invitations and admin invitations are three ways to join a Claude Team or Enterprise organization other than organization discovery, the feature for finding a company's organization at sign-up. An invite link is shared by an admin and lets a person join directly. An email invitation can come from an admin or from an existing member. With an admin invitation, an admin adds the person directly from admin settings. Invite links can go stale: once the admin disables or regenerates one, it no longer works, and the user needs to ask for a new link.